**Wording a request so that the code gets edited**

To have edits carried out, phrase the request as a command:

```text
Make these edits to the authentication flow.
```

"Change this function to improve its performance." works the same way. Compare "Can you suggest some changes to improve this function?", which may bring back a set of ideas with nothing implemented. The difference arises because current models, including Claude 4.6 and later and Claude Haiku 4.5, are trained to follow instructions precisely. Telling them plainly to act, and which tools to use, is the technique of explicit instructions for tool use.